**Q: About to deploy Claude Opus 5.6 in Microsoft Foundry. Any gotchas before I hit the button?**

Two of them. First, Claude Opus 5.6 (`claude-opus-5-6`) has a data retention requirement, and you should check it before you deploy the model.

Second, its hosting is fixed. Foundry has two hosting options for Claude, Hosted on Azure and Hosted on Anthropic, and Claude Opus 5.6 comes only in the latter, where inference runs on Anthropic infrastructure. You can't get an Azure-hosted deployment of it, and you can't get a US Data Zone deployment of it either, because that deployment type requires hosting on Azure. When your plan depends on Azure hosting or on the US Data Zone, pick a Claude model that is hosted on Azure instead.